**Deferred tools and the system-prompt prefix**

A deferred tool is one marked `defer_loading: true` for use with the Claude API's tool search tool on Claude 4.5 and later models. Internally, the API leaves such tools out of the system-prompt prefix. Discovery triggers two steps. First, the API appends a `tool_reference` block inline in the conversation:

```json
{ "type": "tool_reference", "tool_name": "get_weather" }
```

Second, it expands that block into the full tool definition before passing it to Claude.